# Comparison: One Path, Three Methods in the Claude API External Keys Endpoints

The Claude API offers six operations on an organization's external key configs (create, list, get, update, delete and validate), all under `/v1/organizations/external_keys`. Half of them share a single path, `/v1/organizations/external_keys/{external_key_id}`, where `external_key_id` names one config. Only the HTTP method separates these three.

| Method | Operation | Effect |
|---|---|---|
| **GET** | Get External Key | Retrieves a single external key config in the caller's organization by ID |
| **POST** | Update External Key | Partially updates the config and leaves omitted fields unchanged |
| **DELETE** | Delete External Key | Deletes the external key config |

Update External Key uses POST even though it modifies an existing config. Its partial behavior means that a request naming one field alters that field and leaves the rest as they were. Delete External Key differs in scope, since it deletes the config itself.

The GET method appears twice among the External Keys endpoints, and the presence of an ID decides which operation runs. Without an ID, **GET** `/v1/organizations/external_keys` is List External Keys, which lists the external key configs in the caller's organization. With an ID, **GET** `/v1/organizations/external_keys/{external_key_id}` is Get External Key, which retrieves one of them. Both reads are scoped to the organization of the caller.